**Case study: the half-finished report that raised no error**

A team runs a Python agent on `claude-opus-5-6` with web search through the tool runner, the beta SDK helper that loops over tool calls. Some reports stop partway, yet the logs show no exception.

The cause has two parts. Web search is a server-side tool, so the Claude API runs its own sampling loop for the request, and on long jobs that loop hits its iteration limit and returns `stop_reason: "pause_turn"`. The team's installed `anthropic` package is also older than 1.1.0. In those releases the runner ends on a paused turn and hands it back as the final message, with no error. TypeScript behaves the same way before `@anthropic-ai/sdk` 0.121.0.

Because the team is staying on its current version, it handles the pause in a manual loop. A paused turn continues when the response is appended, unchanged, as a new assistant message and another request is made. This block follows every request and precedes all other `stop_reason` checks:

```python
for _ in range(5):
    if response.stop_reason != "pause_turn":
        break
    messages.append({"role": "assistant", "content": response.content})
    # once a response has a container, also pass container=<last container.id>
    response = client.messages.create(
        model="claude-opus-5-6", max_tokens=16000, messages=messages, tools=tools
    )
if response.stop_reason == "pause_turn":
    raise RuntimeError("giving up: turn still paused after 5 resumes")
```

The `range(5)` bound keeps the code from resuming forever. The closing check turns a turn that is still paused into a visible `RuntimeError`, so an unfinished report can no longer pass as complete. Moving to `anthropic` 1.1.0 or later would be the other fix, since the runner resumes by itself from that release.